Suppose two Anthropic organizations on Claude Platform are to use the same encryption key from one key management service. Putting only the first organization's ID on the key is not enough; the second organization's ID belongs there as well. Claude Enterprise follows the same rule. Each ID is what ties the key to its organization, which is how sharing across organizations works under customer-managed encryption keys (CMEK).